`toolrunner.NewBetaToolFromJSONSchema` creates a tool for the beta tool runner in the Claude API's Go SDK from a name, a description and a handler function. No schema is passed in, because it is generated automatically from the `jsonschema` tags on the handler's input struct.

```go
type GetWeatherInput struct {
    City string `json:"city" jsonschema:"required,description=The city name"`
}

weatherTool, err := toolrunner.NewBetaToolFromJSONSchema(
    "get_weather",
    "Get current weather for a city",
    func(ctx context.Context, input GetWeatherInput) (anthropic.BetaToolResultBlockParamContentUnion, error) {
        return anthropic.BetaToolResultBlockParamContentUnion{
            OfText: &anthropic.BetaTextBlockParam{
                Text: fmt.Sprintf("The weather in %s is sunny, 72°F", input.City),
            },
        }, nil
    },
)
```